A university's software group is adopting Claude Code, and its systems administrator has to tell management how one set of rules can be applied to every developer. She wants to know what delivery routes exist before choosing.

Claude Code supports two approaches for centralized configuration. The first, server-managed settings, delivers configuration from Anthropic's servers: an Owner on a Claude for Teams or Claude for Enterprise plan enters it in the claude.ai console, and clients fetch it. The second, endpoint-managed settings, is deployed directly to devices. It can travel through MDM (device management) configuration profiles, through native OS policies, or through managed settings files. The native policies are managed preferences on macOS and the registry on Windows. Her summary can therefore separate the two by origin: one comes from Anthropic's servers, and the other is placed on each machine by the organization.